**Weird one: I'm using `createStream` in the Anthropic PHP SDK, my `foreach` sits silent for ages, and then every event shows up at once. Is streaming broken?**

That symptom points to a buffering HTTP client. Streaming needs a client that returns the response body incrementally. One that buffers holds everything until the Claude API response completes, so the `foreach` loop yields all events together at the end.

There are two fixes. You can install Guzzle, which the SDK configures for streaming automatically when it is the discovered PSR-18 client (PSR-18 being the PHP HTTP client standard that the SDK uses). Or you can supply a streaming-capable PSR-18 client yourself through the `streamingTransporter` request option.